**`planWasEdited`, `awaitingLeaderApproval`, and `requestId`**

These three keys belong to the output of `ExitPlanMode`, the Python Agent SDK's built-in tool that shows a plan for approval. `planWasEdited` is present and True when the user changed the plan before approving it. `awaitingLeaderApproval` is present and True when a teammate sent the plan to the team lead for approval. `requestId` is optional and identifies that approval request.

```python
# ExitPlanMode output (selected keys)
{
    "planWasEdited": bool | None,
    "awaitingLeaderApproval": bool | None,
    "requestId": str | None,
}
```